**Fixing a wrong style rule while sessions may be writing**

*A memory in our Claude Managed Agents store says tabs, but the team uses two spaces. Agents have write access to that store. How can my Python fix avoid wiping out something they just saved?*

Read the memory, then pass the hash from that read as a precondition, which is a check the API makes against the memory's current state:

```python
mem = client.beta.memory_stores.memories.retrieve(memory_id, memory_store_id=store.id)

client.beta.memory_stores.memories.update(
    mem.id,
    memory_store_id=store.id,
    content="CORRECTED: Always use 2-space indentation.",
    precondition={"type": "content_sha256", "content_sha256": mem.content_sha256},
)
```

If the hash no longer matches, the API returns `409` (`memory_precondition_failed_error`) rather than clobbering the other writer. Read the memory again and retry against the fresh state. Memory stores are in public beta (`agent-memory-2026-07-22`, set by the SDK).